For an insurance claims app, a developer wrote preprocessing code that slices every damage photo into a fixed grid before sending the pieces to Claude Fable 5.1. The detail that matters often lands on a tile boundary, and the developer wants the model to pick where to look.

A crop tool fits this need. It is a tool that returns a chosen region of the image, cropped and enlarged, which lets Claude Fable 5.1 examine specific details in more depth. Asked about a hairline crack near a window frame, the model can request that area and inspect the enlarged result. The developer does not have to design the tool unaided: the crop tool recipe at https://platform.claude.com/cookbook/multimodal-crop-tool has a working definition. Such a tool helps by itself, while running the model as an agent with a container of raw images gives the full benefit.